An existing Amazon EKS install of self-hosted Claude Managed Agents loses its `gvisor` class in the last step of the switch to `runc`, the standard container runtime. Finish with any sessions on that class beforehand. Then go to the top directory of the archive that matches the server's release and run the step, which updates the sandbox chart with the values in `cma-values.yaml`:

```bash
helm upgrade cma kubernetes/chart --namespace cma -f cma-values.yaml --wait
```

For a brand-new deployment, the same line begins with `helm install` in place of `helm upgrade`.